A ranked, evidence-backed action list is what a Big Cartel merchant gets from a whole-store audit in the BigCartel Sales & CRO Skills - Automations.app plugin on the Claude marketplace. The audit starts from the shop's URL and looks for friction that affects sales and conversion on the home, collection, product and cart pages and at the public checkout entry. The skill that performs it is audit-big-cartel-store.